**Q: Our Claude for Government organization is brand new and people say they can't use Claude yet. Where do I finish setup, and how do I find out what's stopping them?**

Two pages in the Claude for Government organization admin portal address this. The **Setup wizard** is where you finish setting up a new organization. The **Readiness** page shows what is blocking users from using Claude, and for each item it shows where that item is resolved.

With a new organization, complete the Setup wizard, then open Readiness to see what still stands in your users' way and where to go to fix it. The portal is open to members with the Owner or Primary Owner role, and to tenant administrators for any organization in their tenant.